For testing, a developer at a camera store has been pasting each customer email into the prompt by hand. Production needs one reusable template that accepts any email.

Anthropic's example ticket routing prompt is built inside a Python function, `classify_support_request(ticket_contents)`. An f-string inserts the ticket text between `<request>` tags. An abridged version:

```python
def classify_support_request(ticket_contents):
    classification_prompt = f"""You will be acting as a customer support ticket classification system.

    Here is the customer support request you need to classify:

    <request>{ticket_contents}</request>
    """
```

The complete template goes on to list the valid intents, give examples, and describe the output format, and the finished string is sent to the Claude API as the user message. If the camera store's backend uses another language, the variable is named `ticketContents` in the TypeScript, C#, Go and Java versions and `$ticketContents` in PHP.